**Q: Cowork OTel monitoring: which plans, which sessions, what minimum app version?**

OpenTelemetry (OTel) monitoring for Claude Cowork is offered on Team and Enterprise plans. Coverage includes Cowork sessions that run in the cloud, on desktop, web, and mobile, as well as local desktop sessions.

The Claude Desktop version requirement depends on where the session runs:

- Monitoring sessions in the cloud requires Claude Desktop version 1.22209.3 or later.
- Monitoring local desktop sessions requires Claude Desktop version 1.1.4173 or later.

A version that meets the local minimum of 1.1.4173 but is older than 1.22209.3 qualifies for monitoring local desktop sessions and falls short for cloud sessions.